**Asking again after an incomplete MCP retry**

A Model Context Protocol (MCP) client sometimes retries `tools/call`, `prompts/get` or `resources/read` without all the input that the server listed in its previous `InputRequests` map. Returning an error is not the recommended reaction. Provided the server cannot process the request without the omitted information, it SHOULD ask for that information a second time. Under the Multi Round-Trip Requests (MRTR) pattern in specification version 2026-07-28, the way to ask is a fresh `InputRequiredResult`, the response type that requests additional input from the client.